**Surely a flaw is a flaw? When I audit the eval behind our Claude API prompt experiments, I list the problems in the order I find them.**

Discovery order hides an important difference. Eval defects fall into two severity levels. The first level holds defects that are likely to make the numbers actively misleading, such as a train/test split selected by score or infrastructure errors scored as failures. The second level holds defects that only add noise or limit how far the result generalizes, without flipping the conclusion.

Sort your findings by asking of each one whether it could point the reader at the wrong prompt, model or configuration. Those that could go at the top of the report, and the ones that merely add noise or limit generality follow them.